**From filtration to pathways: Madhav Chavan's view of assessment**

Pratham is an education nonprofit founded in India. Its Anytime Testing Machine (ATM) is a practice assessment system that uses Claude to generate questions, digitize handwritten answers, grade them against rubrics and give personalized feedback. In Anthropic's customer story on Pratham, co-founder Madhav Chavan treated this system as the start of a larger change in how children are tested.

His argument turned on the direction of the question. "Instead of asking children questions about the curriculum, ask them what they know," Chavan said. He held that this reversal could change the purpose of schooling itself: an education system that works as a filtration mechanism could become one that offers differentiated pathways, shaped by each child's interests and background knowledge. He tied the idea to recent technology with the remark, "Before AI, this was not possible."

Chavan also named the learners he had in mind. "AI tools like Claude give us a way to reimagine learning for students who do not have access to advanced educational resources," he said.

Pratham's stated plan for the ATM follows the same line. The customer story gave the organization's three-year goal as evolving the ATM into a learning and credentialing engine, meaning a system that supports study and also issues recognition for it. That engine would recognize competencies gained through non-linear pathways, and it would be available to learners worldwide. The story presented this as a goal, and the flip that Chavan described was his own argument about what could follow.